A team running a contract-review product sends Claude requests through four AWS accounts on Amazon Bedrock. One of the accounts handles Claude Fable traffic. The team would like its business customers' requests and responses not to be stored, and an engineer is ready to start clicking through the AWS console.

The feature is zero data retention (ZDR) for end customers, meaning the customers of the company that builds on Claude. On Amazon Bedrock, setup begins with a conversation with the Anthropic account team. The team should list the AWS accounts it plans to use and point out which ones serve Claude Fable. The Claude Fable account must not be opted in until the account team has answered.

Two more questions belong in the same message: whether the company is able to offer ZDR, and whether any terms it accepted earlier cover the offer.